Priya, a firmware engineer, clones her projects over SSH, so her git remote begins with `git@github.com:` and ends in `.git`. She wants the bottom of Claude Code to link to the repository's web page without her hard-coding an address for each project.

A Claude Code status line script, whose printed output appears in that bar, can derive the address. It reads the remote with `git remote get-url origin`, replaces `git@github.com:` with `https://github.com/`, strips the trailing `.git`, and uses the basename of the URL as the link text, wrapped in OSC 8 escape codes. When no remote URL can be obtained, it prints only the model name.

```bash
#!/bin/bash
input=$(cat)
MODEL=$(echo "$input" | jq -r '.model.display_name')

REMOTE=$(git remote get-url origin 2>/dev/null | sed 's/git@github.com:/https:\/\/github.com\//' | sed 's/\.git$//')

if [ -n "$REMOTE" ]; then
    REPO_NAME=$(basename "$REMOTE")
    printf '%b' "[$MODEL] 🔗 \e]8;;${REMOTE}\a${REPO_NAME}\e]8;;\a\n"
else
    echo "[$MODEL]"
fi
```